**`distinct_user_count` is null on all my rows. Bug? And once it works, does a week-long query add up the daily numbers?**

It is not a bug. In List User Activity (`GET /v1/organizations/analytics/users`, Claude Enterprise plan, `read:analytics` scope), `distinct_user_count` gives the number of distinct active users a row represents. It is set only for grouped rollups and is null on per-user rows. To get a value, group the results:

```
group_by[]=rbac_group_id
```

As for the week-long query, the daily values are never summed. In date-range mode the field is recomputed as an exact distinct count of the group's active members across the requested window.